**How do I get to the comment button on a Claude Slides deck without a mouse? I'm stuck inside a slide.**

The "Comment" button for a Claude Slides deck or a Claude Design design sits in the header of the artifact panel, the panel that opens beside your conversation. Since your focus is inside the artifact, press Escape repeatedly until it lands on the artifact panel, then press Tab until you arrive at the button. It appears as an icon. If the artifact has open comments, the button's label carries the count, for example "3 open comments," so expect that number in its name. In Safari, if Tab skips buttons, use Option+Tab. Claude Docs is different: it has its own comment shortcut.